"Do no harm" is a principle Epic takes seriously because it works in healthcare, according to Seth Hain, the company's SVP of R&D. In Anthropic's customer Q&A, Hain said the principle starts with Epic's own development pipelines. That means understanding how to raise the quality of code as it goes out the door, and how to use new capabilities, such as skills and MCP servers, to carry out additional checks the company could not do before.